Batch API pricing and prompt caching pricing work together on the Claude API. The Batch API is meant for tasks that are not time-sensitive, and prompt caching lowers the cost of context that repeats across requests. A developer can use both features at once, and both discounts take effect, which gives significant savings compared to standard API calls. One exception concerns Claude Managed Agents: its sessions are stateful and interactive and have no batch mode, so the Batch API discount does not apply to them, although prompt caching multipliers do.